**`GetRotation()` on `YUVRawDataI420`**

`GetRotation()` is a method of `YUVRawDataI420`, the raw video frame type in the Zoom Windows Meeting SDK. It returns the frame's rotation in degrees: 0, 90, 180 or 270. A value of 0 means normal orientation and needs no correction. Any other value means the frame has to be rotated before it is displayed or processed, as in this example from the Zoom plugin's raw video capture guide.

```cpp
void ProcessFrame(YUVRawDataI420* data) {
    int rotation = data->GetRotation();  // 0, 90, 180, or 270

    if (rotation == 0) {
        SaveFrame(data);
    } else {
        RotateFrame(data, rotation);
        SaveFrame(data);
    }
}
```